**Keeping a broken synced plugin away from members**

To stop Claude from loading a broken repository-synced plugin until its fix has synced, even for members who already installed it, an Owner of a Team or Enterprise organization changes availability in up to three places: the plugin itself, any outer plugin whose folder contains it, and, on Enterprise, each group that has a **Group access…** setting for it. Groups matter because their setting takes the place of the organization-wide one for their members. The value to choose in each place is **Not available**, which also removes the plugin from members' view and is switched back after the sync.